The per-turn grading pitfall affects evals of Claude apps whose inputs are multi-turn conversations. Per-turn grading judges every assistant turn independently of the others. A turn can seem fine in isolation and still be downstream of an earlier wrong turn, so the grader marks it "good" although the conversation is not. Because of this blind spot, grading the conversation outcome is the default, with per-turn scores used only when they are explicitly wanted.